Suppose an administrator wants the scan result and component list of an older build, one that members are no longer served. The plugin object in the Claude Enterprise Plugins API won't answer that, because its `display_name`, `description`, `manifest_version`, `content_scan`, `components` and `reach` describe the served version. The same six fields exist for every upload, together with the uploader in `created_by` and the `release_notes` that claude.ai lists in version history. The object that holds them is the plugin version, an immutable snapshot of the files from one upload.